GoMarble, a paid media agent offered as a plugin in the Claude marketplace, covers several analysis and writing tasks according to its listing. It can diagnose performance, analyze winning creative and research competitor ads. The listing also says that it can write creative briefs and build reports, all from inside Claude.